**A 200 from Zoom's GraphQL endpoint means my query worked, right?**

No. According to the GraphQL reference in the partner-built Zoom plugin (part of Anthropic's `knowledge-work-plugins` repository), the beta Zoom GraphQL API always returns HTTP 200. A failure is reported in the response body, in an `errors` array, and the status code does not signal it. Code that checks only the HTTP status will therefore treat a failed query as a success. Parse the JSON that comes back from `https://api.zoom.us/graphql` and look for `errors` before you use `data`. In the plugin's sample failure, the body has `data` set to `null` and an error whose message is "User not found".